Fifteen tools let Claude handle Domino's ordering in India. Six have names beginning with `get-`: `get-applicable-promos`, `get-loyalty-menu`, `get-product-recommendations`, `get-recent-orders-for-reorder`, `get-saved-addresses` and `get-wallet-balance`. Two begin with `manage-`, namely `manage-auth-otp` and `manage-loyalty-enrollment`. The other seven are `browse-menu`, `initialize-shopping-cart`, `order-status`, `place-order`, `refresh-auth-token`, `resolve-delivery-store` and `track-live-order`. Together they make up the tool list of Domino's India, an India-only plugin in the Claude marketplace on claude.com.